# Code review: git keys in a project's Claude Code settings

A teammate proposes this `.claude/settings.json`:

```json
{
  "includeGitInstructions": false,
  "prUrlTemplate": "https://reviews.example.com/{owner}/{repo}/pull/{number}",
  "attribution": {
    "commit": "",
    "pr": ""
  }
}
```

**Placement.** All of these keys are accepted in any settings file, so the project file is valid for them.

**`includeGitInstructions`.** The team has its own git workflow skills, which is a sound reason to switch this Boolean from its default of `true`. Be aware that `false` removes two things: the built-in commit and pull request instructions, and the git status snapshot read at conversation start. Also, `CLAUDE_CODE_DISABLE_GIT_INSTRUCTIONS` outranks this key for one session, so the file is not the final word in every run.

**`prUrlTemplate`.** This string, unset by default, redirects the PR links in the footer badge and in tool-result summaries from `github.com` to the internal review tool. The template uses three of the five placeholders that Claude Code fills from the PR URL; `{host}` and `{url}` are the other two. Its reach is limited to links that Claude Code renders itself. A `#123` that Claude types in a message is untouched, GitLab merge request links keep their GitLab URL, and any URL lacking the `/pull/<number>` shape passes through as is.

**`attribution`.** An empty `commit` hides commit attribution. If the intent was different wording, use a string such as `"Generated with AI\n\nCo-Authored-By: AI <ai@example.com>"`, since trailers are allowed there. The empty `pr` suppresses the default description line, `🤖 Generated with [Claude Code](https://claude.com/claude-code)`.